Inside the results of a shipping-address parser's test run, a developer finds a row marked as passing beside a transcript in which Claude's parsed postcode is plainly wrong. A colleague recalls that the runner might try failed cases again, but nobody is certain.

The `/claude-api hillclimb` flow, which iterates on an app against a fixed eval, settles this before the loop starts. It asks whether the eval runner retries failed cases. When the answer is yes, it asks which attempt supplies each of three items written to the results: the grade, the transcript and the usage.

For the parser, a grade from the last attempt paired with a transcript from the first would explain the odd row. A case's transcript and score must come from the same model call, and by default a pass earned only on retry counts as a fail.